An email arrives from risk detection on your self-hosted Claude Managed Agents server, but it offers no link to open the console. One setting corrects this. Give the server the console's address, using `https` and leaving off any path, and then apply the change as you would for other server settings. The setting that holds the address is `console.url`.